**`count` and `from` in Claude Approvals seat sets**

In a Claude Approvals rule in `.claude/approvals.yml`, the verdict's `seats` key can be a list of sets, and each set has two keys. `count` is how many accounts the set requires, from `1` to `16`. `from` is a people list, which names the accounts that count. Every set has to reach its count, and one person can count in several sets. The plain form `seats: N` is short for `seats: [{ count: N, from: humans }]`.

```yaml
seats: [{ count: 2, from: humans }, { count: 1, from: acme/security }]
```